**Thread went idle with `retries_exhausted` on restart, scripts still open. Do they resume?**

No. This concerns Claude Managed Agents (beta) sessions with async tools, in which scripts make the agent's tool calls. Suppose an `exhausted` error from outside a model request, a `session.error` event with `retry_status` of type `exhausted`, arrives as the thread starts to run again, and the thread goes idle with `retries_exhausted` while scripts are open. The next time that thread runs, the server ends all of them.

Scripts that wait on you are included. This differs from the ordinary case of a message that ends scripts after a stop, where a script waiting only on you stays open. Ending a script closes its open calls, and an answer for a closed call has no effect on that call.